Route optimization for a moving company's fleet takes minutes, so the scheduling assistant launches it and keeps talking with the office manager. Later, an attempt to summarize the long chat returns a 400 error. The developer's workaround is to wait for the job to end and retry, but the retry fails too.

The assistant uses async tools, where a `tool_result` block can have `status: "running"`. The summary is on-demand compaction, a Messages API beta on select models (header `compact-2026-09-04`), requested with the `compaction` parameter. Any request that sets `compaction` is rejected with a 400 error if a `tool_result` block with `status: "running"` is in its `messages`.

Waiting does not help, because the check concerns the block and not the job. Even after the tool has finished, the error continues as long as that block remains in `messages`. Inspect the history for such blocks before compacting.